Nobody on the subtitle-translation team expected the result: a stripped-down prompt sent to the Claude API beat their carefully tuned one by a wide margin on the test suite. A teammate proposes spending the week on theories about why the model prefers less context.

Before any theorizing, the test suite deserves suspicion. In practice, the most surprising results from an eval (a scored set of test cases used to compare models, prompts or configurations) usually turn out to be bugs in the eval rather than facts about the model. Claude Platform's eval guidance puts the trade plainly: an hour of auditing up front routinely saves days of chasing phantom differences.

So the team spends that hour first. They run a handful of cases end-to-end, read the harness and grader code, and inspect the case data. The week of theories waits until the audit shows that the gap survives.